A new cookbook submitted to anthropics/claude-cookbooks, or a significant update to one already there, is checked against five points. Its title should be clear and descriptive. It should state the problem or describe the use case. The code should be well commented and easy to follow, and expected outputs or results should be included. Finally, the cookbook needs an entry in the file `registry.yaml`. The repository's pull request template collects these five points under the heading "Cookbook Checklist (if applicable)".